A junior attorney assumes the safest course is for Claude to reread every contract the extraction software flagged, and is surprised when only a fraction gets checked. That is how the ai-tool-handoff skill is written. In the corporate-legal plugin of Anthropic's claude-for-legal repository, this skill does not entirely replace Luminance or Kira output with its own judgment. It follows the trust level in the practice profile, `~/.claude/plugins/config/claude-for-legal/corporate-legal/CLAUDE.md`. If that file says to spot-check 10%, the instruction to Claude is to "check 10%, not 100%." A spot-check means randomly sampling that share of flagged documents, reading the actual clause in each, and comparing it with the tool's extraction. The batch is accepted if the error rate is low, and the sample is widened if errors are found.